A bootcamp graduate is following along with her first agent project. She runs `npx tsx hello-world.ts`, and the program stops with this message:

```
Failed to spawn Claude Code process: spawn node ENOENT
```

The error comes from the way that the TypeScript Claude Agent SDK starts an agent. It launches a Claude Code CLI process as a subprocess, using the Node.js binary named in the `executable` option of `query()`. The solution that the SDK's Hello World example gives for this exact message is to set that option to `node`:

```typescript
options: {
  executable: "node",
  // ... other options
}
```

There is a second check for "ENOENT" errors on spawn. The directory given in the `cwd` option, the agent's working directory, must exist. In the Hello World example, `mkdir -p agent` creates it.